**We keep tweaking the prompt hoping for savings on our Claude app. How do we know when to give up on that lever?**

Decide in advance, using a named falsifier. That is a statement registered in the round's proposal, in the form "if X happens, the lever is dead; say so". Because the stopping condition is written before results arrive, the outcome either triggers it or doesn't.

One measured cost search shows it working. The optimizer had predicted intervals for its round-2 cells (the configurations under test), and both results landed just below them. It acknowledged the misses, re-centered its predictions, and registered a falsifier for round 3. That falsifier cleanly caught that the prompt lever delivered no win. For your search, name the X for the prompt lever before the next round runs.